The address studio.cmopartners.co is the destination of a connector called Cmo Studio. That connector is one of two items included in a Claude marketplace plugin for getting apps online from Claude Code, Cursor or any AI agent; the second item is a component named cmo-studio. Both belong to the plugin listed under the name CMO Studio.